How does a platform learn that Anthropic has withdrawn a customer's approval for Enterprise Frontier Safeguards (EFS) before requests start failing? It retrieves the customer's user profile on a schedule, reads the status value, and checks whether a feature it depends on has become `inactive`. On Claude Platform only, it can also subscribe an organization webhook to a change event that prompts an earlier check, though the event misses some changes and so cannot replace the schedule. These three pieces (the status values, the features, and the change event) make up the EFS status fields and events.